Marguerite inherited an older MCP integration at a logistics firm. She finds two code paths for introducing the client to a server: one reads a hand-entered ID from a settings file, and the other posts a description of the app to the server at connection time. She wants names for both.

They match the two approaches that the Model Context Protocol supported when proposal SEP-991 was created on 2025-07-07. The first is pre-registration, in which client developers or users manually register the client with each server. The second is Dynamic Client Registration (DCR), which registers just in time by sending client metadata to a register endpoint on the authorization server.

SEP-991 proposed a third option, Client ID Metadata Documents, where the client ID is an HTTPS URL. The proposal is a historical record, and the current MCP specification states today's requirements.